**vidiq-competitor-watchlist**

`vidiq-competitor-watchlist` belongs to the vidIQ plugin for Claude and audits the competitor watchlist of an authorized YouTube channel. It identifies direct competitors and format references, and it discovers emerging channels. The component also deals with follow/unfollow changes in two ways: it can propose them, or it can execute them when they have been explicitly approved.